**Decision guide: can I use Claude's secure form on my plan and browser?**

Claude's secure form lets a user enter a PIN or an API key during a browser task without pasting it into the chat. Anthropic's Claude changelog announced it on Dec 18, 2026. Whether it is available to you depends on your plan and on the browser you use.

*Start with the plan.* As of the Dec 18, 2026 changelog entry, the feature was rolling out on Pro, Max, and Ultra plans. It was also rolling out on Team and Enterprise plans, with a condition attached: those plans have to be eligible. The entry's wording was "rolling out," which describes a release in progress on that date.

*Then check the browser.* Three browsers support the secure form: the built-in browser in Claude Cowork, Claude in Chrome, and the cloud browser. Team and Enterprise plans don't include the cloud browser, which removes one of the three for those customers.

*Read off the result.*

- On a Pro, Max, or Ultra plan, you were in the rollout as of that date, and the changelog states no eligibility condition for these plans.
- On an eligible Team or Enterprise plan, you were also in the rollout. Because the cloud browser is not part of these plans, the relevant browsers are Claude in Chrome and the built-in browser in Claude Cowork.
- On a Team or Enterprise plan that is not eligible, the announced rollout did not cover you.